# Troubleshooting: "Its agent definition was not restored" in Claude Code agent teams

**Symptom.** In a Claude Code agent team, a lead session works with teammates, and a teammate can be spawned from a subagent definition. When Claude messages a teammate that has stopped, Claude Code brings it back, but it may do so without re-applying that definition. A notice naming the reason follows the resume report in the tool result of the agent that sent the message. For a definition file from a folder with no saved trust, it reads:

```text
Its agent definition was not restored: the folder its definition file came from is not trusted (source: projectSettings), so the teammate is running with the team-essential tools and no custom instructions. To restore it, the user needs to run Claude Code in that folder once and accept the trust dialog (the --debug log names the folder); do not change trust settings on the user's behalf.
```

**Effect.** The teammate is running again, but it has only the team-essential tools, and its custom instructions are missing.

**Scope of the check.** The trust check covers definitions in the `.claude/agents/` directory of the project and in the `.claude/agents/` directory of any `--add-dir` directory. Trust accepted for a parent folder does not satisfy it.

**Fix, option 1.** Look up the folder in the `--debug` log, run `claude` in that folder, and accept the trust dialog. Claude Code re-applies the definition the next time it brings the teammate back. The lead session does not need a restart.

**Fix, option 2.** Open `~/.claude.json` and set the `hasTrustDialogAccepted` entry to `true`, using the exact `projects["<path>"]` key that the debug log prints.

Both fixes are steps for the user, since the notice tells Claude not to change trust settings on the user's behalf.